Deleting a Claude Code background session, from agent view (research preview) or with `claude rm`, affects the git worktree the session used to isolate its work. In v2.1.208, deletion began removing that worktree even after the session had moved it onto a different branch. Two exceptions were added: when the worktree has commits that aren't pushed anywhere, or when another session claims it, the worktree is kept together with the session row. Earlier versions destroyed the commits or orphaned the worktree.